Karim's budget-tracker widget for Claude uses a fixed `_meta.ui.domain`, and he wants older copies retired only within their own chat. He searched the host data for a chat identifier to add to his channel name and found none.

There isn't one. For an MCP App, neither `hostContext` nor the tool-call arguments contain a Claude-provided conversation ID. When an app needs both a fixed domain and per-conversation supersession elections (the process by which older copies disable themselves), it generates its own scope key on the server, for example a UUID minted once per client connection. The server returns it in `structuredContent`, and the widget appends it to the `BroadcastChannel` name. In this TypeScript sketch, `scopeKey` is a name Karim chose:

```ts
// Server: part of the tool result
structuredContent: { items: list, seq, createdAt, scopeKey },

// Widget: after reading scopeKey from the toolresult event
const channel = new BroadcastChannel(`my-app-cart-supersede-${scopeKey}`);
```